The computer use tool on the Claude API is a client tool, meaning Anthropic defines it and your application runs the calls. It has three `type` values:

| `type` | Beta header |
| --- | --- |
| `computer_toolset_20260801` | None |
| `computer_20251124` | `computer-use-2025-11-24` |
| `computer_20250124` | `computer-use-2025-01-24` |

The first is the stable successor to the two beta versions, which are available on the models listed for them. Browser use is a separate tool, and `browser_toolset_20260801` is its first version.